Deep into a long contract-comparison session, a real-estate brokerage's agent stops without giving an answer. The trouble began when the developer set `pause_after_compaction`. The hand-written Python loop on the Claude API only continues on `tool_use` and `pause_turn`, so it mistook the `compaction` stop reason for the end.

With `pause_after_compaction` set, a manual agentic loop must also continue when `stop_reason` is `compaction`. That turn's full `response.content` is appended like any other continuing turn. No tools run for it, because tools run only at `tool_use`.

```python
for _ in range(30):  # cap the turns
    response = send_request(messages)  # app helper; sets pause_after_compaction
    if response.stop_reason not in ("tool_use", "pause_turn", "compaction"):
        break
    messages.append({"role": "assistant", "content": response.content})
    if response.stop_reason == "tool_use":
        messages.append({"role": "user", "content": run_tools(response.content)})
```

Here `run_tools` is the app's own function, and each `tool_result` it returns includes the matching `tool_use_id`.